Marcus reviews contributions to an open-source library and is labelling a new Claude Code slash command for checking pull requests. His first draft reads "This command reviews PRs", and his second is just "Review". Neither feels right.

The frontmatter reference in the plugin-dev plugin lists both as bad examples of the `description` field, the short text shown in `/help` output. The first carries an unnecessary "This command", and the second is too vague. Its advice is to stay under 60 characters for clean display, start with a verb such as Review, Deploy or Generate, be specific about what the command does, and avoid redundant words like "command" or "slash command". One of its good examples suits Marcus exactly:

```yaml
description: Review PR for code quality and security
```